After signing in to Sentry from Claude Code, a QA lead named Tomasz sees a connected status but doesn't trust it yet. He wants evidence that Claude is really pulling data from his account before he shows the setup to his team.

The check is to give Claude a question that can only be answered through the service. In a Claude Code session, Tomasz asks:

```text
What Sentry projects do I have access to?
```

He then reads the output for tool calls. Claude Code labels the tools of an MCP (Model Context Protocol) server with the name the server was given when it was added, so calls marked `sentry` show that Claude went through the Sentry server to answer. The same test suits any signed-in MCP server: ask something that needs the service and look for that server's name on the tool calls.